**"Allow for this task" vs "Allow for all tasks" on a Microsoft 365 write prompt in Claude Desktop: what's the difference?**

Both choices appear in a task or a chat when Claude Desktop 20.12914.0 or later asks to run a write tool of the local Microsoft 365 connector. **Allow for this task** covers that tool until the task ends. **Allow for all tasks** also covers later tasks, and it reaches the runs of scheduled tasks in the Claude tab unless your administrator has set `mcpScheduledTaskApprovalLifetimeDays`.

Eleven tools get no lasting approval: the eight send tools (such as `outlook_send_mail`), `outlook_delete_event`, `outlook_respond_to_event`, and `outlook_set_vacation`. After either approval, an email or other text that Claude reads can lead it to call the tool again without anyone being asked.